The Claude Enterprise seat, the single seat type used by all new Enterprise plans, carries no individual token allowance. Its fee gives a person access to Claude on web, desktop and mobile, plus Claude Code and Cowork, and it includes no usage. The tokens that members consume are billed together for the whole organization at API rates, and it makes no difference to the billing which member consumed them.